The size, length and error count of a run are captured by skill-creator, a plugin in Anthropic's anthropics/claude-plugins-official repository. Characters across all output files are totaled in `output_chars` and those of the transcript in `transcript_chars`. Major execution steps are counted in `total_steps`, errors during execution in `errors_encountered`, and the output files produced are named in `files_created`. These five fields appear alongside the tool call counts in the executor agent's `metrics.json`.